**Q: I clicked "Export logs" in our Claude Enterprise settings and expected a file to download in my browser, but nothing showed up. Did it fail?**

Probably not. The audit log export arrives by email: Claude aggregates the organization's logs and then sends a download link to the Owner who requested the export. Because aggregation takes time, there may be a delay between your click and the email.

Watch the inbox of the person who triggered the export, since that Owner is the recipient. The link is active for 24 hours, so download the file within that window. The export covers the organization's audit logs from the past 180 days.